**An older tutorial had me build my remote MCP server on HTTP+SSE. That's still the standard way to connect to Claude, isn't it?**

It still works, but it is no longer the one to choose. The transport is the way Claude and your MCP (Model Context Protocol) server exchange MCP messages, and for a remote server you should use Streamable HTTP, which the MCP specification defines for remote servers. Claude does support the legacy HTTP+SSE transport, so your existing server can connect. However, HTTP+SSE is being deprecated in favor of Streamable HTTP. Start any new remote server for Claude on Streamable HTTP, and expect to move the older one over.